Skipping Zod when defining a Claude tool in TypeScript has a cost: the arguments Claude produces reach the tool with no runtime validation. A developer who needs those arguments checked writes the check in the tool's `run` function. This applies to `betaTool()`, the Anthropic TypeScript SDK helper that accepts ordinary JSON Schema for the beta tool runner, which automates Claude's tool-calling loop.

```typescript
import { betaTool } from "@anthropic-ai/sdk/helpers/beta/json-schema";

const sumTool = betaTool({
  name: "calculate_sum",
  description: "Add two numbers together",
  inputSchema: {
    type: "object",
    properties: { a: { type: "number" }, b: { type: "number" } },
    required: ["a", "b"]
  },
  run: async (input) => {
    if (!Number.isFinite(input.a) || !Number.isFinite(input.b)) {
      return "Both a and b must be numbers.";
    }
    return String(input.a + input.b);
  }
});
```